**Advisor and orchestrator side by side for Claude API workloads**

Both patterns combine a frontier Claude model with cheaper models, and they assign the roles in opposite ways. Effort, mentioned below, is the setting that trades cost for intelligence on a model that supports it.

| | Advisor | Orchestrator |
|---|---|---|
| Who leads | A cheaper executor runs the loop. | A frontier model plans and delegates. |
| Other role | A frontier model is consulted on hard decisions. | Cheaper workers handle the bulk work. |
| Condition for paying off | The capability gap is wide and consults really happen. | Many independent pieces exist, ideally more than one context window holds. |
| Weak point | The consult rate can fall from most tasks to nearly none when effort is lowered, leaving the pair below the executor alone. | A dependent chain or single-context job pays for a plan, a handoff and a merge that one model gets free. |

**What Anthropic measured.** For the advisor, the flagship pairing on the coding benchmark fell about on the executor model's own effort curve. For the orchestrator, work too large for any context window cost about half of what the frontier model cost alone, with a lower score. On routine search work the orchestrator served as tail insurance, at about half the average cost and less still on the expensive tasks, but the advantage reversed on the harder full set.

**The single-model baseline for each.** Before adding an advisor, sweep effort on the executor and price the stronger model by itself, and identify a cheap signal for gating consults, because the executor lacks the judgment to spot hard cases. Before adding an orchestrator, check the shape of the work. In every measured case of one dependent chain or one context, the coordinator's model alone at lower effort came out ahead.